Inference hooks is set up once for an entire Claude Enterprise organization. That single setup, which sends prompts to a server the organization hosts for a policy check, covers Claude, Claude Code, Cowork, and more. Its reach includes tool calls made through skills, plugins, and connected tools. Tool calls are sent to the server before they run when the "Validate tool calls" setting is on.